**Which Anthropic SDK package to use for each language**

Developers who want to call Claude from TypeScript work with Node and npm, and the Anthropic SDK package for them is `@anthropic-ai/sdk`:

```
npm install @anthropic-ai/sdk
```

Those who write Python use pip, where the Anthropic SDK goes by the shorter name `anthropic`. The two names differ, so the package has to match the language of the project.